**Matching a Claude Enterprise administration task to its API**

Three administrative jobs map to three different APIs, and each API changed between December 11 and 16, 2026.

**To see what a cost code spent, use the Usage and Cost Analytics API.** On December 16, 2026, it gained a breakdown of usage and cost by tag. A cost code is one example of a tag. The breakdown covers projects and also the chats and sessions that sit outside them. It launched in beta for eligible Claude Enterprise organizations, so confirm eligibility before you build a finance report on it.

**To manage plugins, use the Plugins API.** Claude Enterprise organizations can take inventory of their plugins with it, publish new versions from their own pipelines, and decide who can use each plugin. Its beta ended on December 14, 2026, which removed the need for the `ce-plugins-2026-09-01` header. Requests that leave the header out must send a valid `anthropic-version` header, and their responses spell `content_scan.reason` values with underscores in place of hyphens.

**To remove a finished project, use the Compliance API.** On December 11, 2026, it became able to delete projects in the new projects experience, along with their files. The deletion reaches beyond the project: its remote sessions are deleted too, and chats that continue in those sessions can be affected. Export whatever you must keep before you delete.

As an example, consider a department that is closing out a product launch. An administrator can pull the launch's spending by its cost code tag, use the Plugins API to adjust who can use the launch team's plugin, export the material worth keeping, and delete the project as the last step.